**Putting a UI mockup into an html-plan page**

To show an interface in a plan, an html-plan author writes actual markup in a `<template>` and wraps it in `doc-mock`. The width designed for goes in `w`; the markup is drawn at that width inside a shadow root and then shrunk to fit the column. Five frames are available: `none`, `browser`, `phone`, `desktop` and `terminal`. The frame's chrome takes its text from `url` and `title`, height is cut off by `h`, and text can appear above through `label` or below through `caption`. When multiple mockups depict the same app, their common CSS lives in a single page-level block:

```html
<style data-mock-shared>…</style>
```